Family-history books are the product of a genealogy service whose agent has Claude write chapters into a tool. Whenever a response ends unexpectedly, the agent resends the identical request, which often fails the same way.

The tool streams its input with `eager_input_streaming: true` on the Claude API, and the response's `stop_reason` tells the agent what to do. Only `tool_use` permits running a tool, because every other stop can leave the input cut off while still parseable.

| `stop_reason` | Recovery |
| --- | --- |
| `max_tokens` | Retry with a higher `max_tokens` |
| `model_context_window_exceeded` | Shorten the conversation |
| `pause_turn` | Continue the turn without running any tools |
| `refusal` | Stop |
| `schema_enforcement_failed` | Stop |

None of these five rows runs a tool. On `tool_use` itself, the agent still validates the parsed input against the tool's schema before saving the chapter.